**How Campfire prioritized its AI projects**

Campfire, an accounting software provider that builds on Claude, prioritized its AI projects based on usage data and on time spent in its software, in order to maximize customer impact. Anthropic's case study gives the background: traditional accounting software had reached its limits with rule-based automation, leaving accounting teams bogged down by manual tasks. Campfire's goal was for customers to achieve faster monthly closes while maintaining accuracy and auditability.